Some connector downloads in the Compliance API activity feed have no content hash. That happens when Claude fetched the file in parts, when the download was left unfinished, or when the organization uses a customer-managed key. The hash in question, a lowercase-hex SHA-256 digest of the file's contents, belongs to the `claude_file_imported` activity and is stored in its `file_sha256` field, which is null in each of those cases.